`config()` is the Zoom Apps SDK method that, in the words of the Zoom plugin's `zoom-apps-sdk` skill, "gates everything." It must be called first and must list all capabilities the app uses, since unlisted capabilities throw errors. Checking `unsupportedApis` shows client version compatibility. The SDK only works inside Zoom, so `zoomSdk.config()` throws outside the Zoom client, and the skill wraps it in try/catch with a browser fallback:

```javascript
try { await zoomSdk.config({...}); } catch { showBrowserPreview(); }
```